**Briefing: what comes with the Fysigo plugin for Claude, and when it is used**

*Contents.* The marketplace listing for the Fysigo plugin shows two items under "What's included". The first, named Fysigo, is the connector, and it connects to app.fysigo.com. The second is a component named fysigo-mcp.

*Role of fysigo-mcp.* This component carries the marking "18+ only". Its description says that it is for running a Fysigo coaching practice through the Fysigo MCP server.

*Conditions for use.* The description of fysigo-mcp sets two conditions that apply together. The Fysigo tools have to be connected, and a coach or a member has to make a relevant request. Requests that it names include asking to build, change, assign, review or log a training program. Both roles are mentioned, so the request may come from a member as well as from a coach. A coach asking to assign a training program while the Fysigo tools are connected matches the description. The same request made without the tools connected does not meet the first condition.

*Sign-in and visibility.* According to the listing, the user signs in to Fysigo a single time. The listing also states that Claude only sees what that user can see in the Fysigo app. A coach's request to review a training program is therefore bounded, on the listing's account, by what that coach is able to see in the app.